A technical reviewer is evaluating an example project for her team and wants to know what unusual inputs and failures its authors thought about, beyond the normal path.

The test README of the Browser Use Demo in Anthropic's claude-quickstarts repository sorts its edge cases into five categories. Boundary conditions include empty strings, lists and dictionaries, single item collections, None values and messages of 100k+ characters. Type mismatches cover wrong types, missing required fields, extra unexpected fields and invalid message structures. State inconsistencies include tools referenced but not in `session_state`, along with partially initialized state, concurrent modifications and corrupted state. Error conditions span import errors, asyncio exceptions, environment variable errors, lambda evaluation failures and Base64 decode errors. Performance edge cases include histories of 1000+ messages, content nested 100+ levels, circular references, and Unicode and special characters.